A routine, in Anthropic's On-Call Kit, is a standing task that Claude runs in the Slack channel on a schedule or trigger, such as "watch #ci-alerts" or "post the handoff Monday 9am". A person creates one by pasting or saying the request in the channel, and anyone in the channel can list or disable routines. The kit uses a canvas, Slack's built-in document attached to a channel, to list the channel's routines and, optionally, to hold the weather report, which is the kit's standing status report.